**Client information in one place, then put to work**

An advisor who wants a client's information in one place needs access to custodians, asset managers and wealth technology providers; connectors give Claude that access. Turning the information into meeting prep, portfolio analysis or compliance checks is the job of skills, which Anthropic describes as serving the advisor's own judgment and style. Connectors and skills together are the two parts of Anthropic's Claude for Financial Advisors.